**Which events that I send to a Claude Managed Agents session skip the waiting-in-line state?**

Three do: `user.define_outcome`, `user.custom_tool_result` and `user.tool_result`. The session processes each of them the moment it receives it, so the copy echoed back to you has its `processed_at` timestamp (ISO 8601, set when processing finishes) filled in from the start. Other events you send, such as a `user.message`, show `processed_at` as `null` while they are queued behind earlier events. If your client displays a "pending" badge whenever `processed_at` is `null`, expect that badge never to appear for these three types.